**Q: I switched to another claude.ai organization, and now the marketplace I'd added from claude.ai looks empty in Claude Code. Did I lose it, and are my plugins gone?**

You lost neither. Signing in to a different claude.ai organization, or signing out, leaves a marketplace added from claude.ai configured in Claude Code, but it displays no plugins in that state. Any plugins you had already installed from it continue to load.

This applies to marketplaces that claude.ai lists and that you add by name, such as an organization's plugin library. Claude Code registers them under local names starting with `claudeai-`, for example `claudeai-organization-library`, and adding them requires v2.1.273 or later.